**Can't the skill just read `RunTimeHours` from M3 for operation times? The unit is right there in the name.**

The name is misleading. The Claude for Manufacturing plugin's ERP connector file warns that the Infor M3 field `RunTimeHours` is not hours, and the skills are never to use it. They read four other fields for operation times: `SetupTime`, `RunTime`, `UsedLaborSetupTime` and `UsedLaborRunTime`, which the file lists under the M3 call `PMS100MI_LstOperations`. Those values are read in the time unit that the plant's profile records for M3 under its `### ERP scope` heading. That unit is asked for during onboarding, because M3 sets it per work center.